Anthropic's announcement of the Claude Partner Network reseller program, which launched in Japan and Korea, included two claims about those markets. The first was that the number of enterprises using Claude in Japan alone had increased tenfold since October 2025. The second was that partners in Japan and Korea had delivered some of the most sophisticated Claude deployments.